**Q: Experienced with tool use, new to this skill. How does the custom-tool mock in launch-your-agent work mechanically, and how do I retire it?**

In Anthropic's launch-your-agent skill for Claude Managed Agents, the custom-tool mock stands in for a connector that isn't wired yet. A `custom` tool with a realistic `input_schema` is defined on the agent. When the agent calls it, the call surfaces as `requires_action`, and it is answered in-session with a stubbed `user.custom_tool_result`, for example:

```json
{"ok": true, "id": "mock_123"}
```

Retiring the mock means replacing the custom tool with the real `mcp_toolset` entry. The skill reserves this style for sessions where the founder wants to feel the interaction live, and says it isn't suitable for unattended schedules.